Designers who want Claude's help critiquing a design, managing a design system, writing UX copy, checking accessibility, synthesizing research or handing work off to developers can get all six from one package. Cowork, which is Anthropic's agentic desktop application, is the primary environment that this package targets, and Claude Code can run it as well. The package is the Design plugin, one of Anthropic's own plugins in the knowledge-work-plugins repository on GitHub.